**Q: Our backend is in Go and our scripts use the CLI. I can't find `access_type` under that name. What do I set on user profiles for customers applying for ZDR?**

A: The name differs by language. In Go and C# it's `AccessType`, in Java and PHP it's `accessType`, and in the CLI it's `--access-type`. For end customers applying to Anthropic for zero data retention (ZDR), create one Claude API user profile per end customer with the access type set to `application`, which is the default. After that, attribute each request you make for that end customer with the user profile's ID.